**`cmek_key_network_blocked`**

`cmek_key_network_blocked` is a 400 error that Claude Platform requests can return once a customer-managed encryption key (CMEK) is set up. It means the network access controls of your key management service, for example a KMS firewall or an IP allowlist, stopped Anthropic's request. Nothing need be wrong with the key itself. To fix it, allow Anthropic's published IP addresses in the service's network rules. If your configuration already looks correct, contact Anthropic support.